The `k12-check-for-understanding` skill, from Anthropic's anthropics/k12-teacher-skills repository, defines a Check for Understanding (CFU) as small on purpose. In its words, a CFU is "a five-minute read of where a class is, not an assessment event." A CFU is read for what it reveals about student thinking and is not scored. For that reason the skill treats a quiz, a test, a practice set or a bare answer key as a different job from the one it does.